# `allowedWorkspaceFolders` path rules on SSH hosts in Claude Desktop

`allowedWorkspaceFolders` entries on SSH hosts came under stricter rules in Claude Desktop v3.6556.1 (2026-10-22). An entry is left out, and allows nothing, unless it is a full path for that host with no `..`. So `~/work` counts and `work` does not; on Windows, `C:\work` counts and `\work` does not. A symbolic link listed inside another listed folder is left out as well, so list the folder that it points to.